Someone writing evaluation questions for an MCP server works from the target API's documentation, the tools' schemas, docstrings and descriptions, and later from read-only calls to those tools. One thing stays off limits throughout: the code that implements the MCP server. The ban holds at every stage of the process, not only the early ones, according to the evaluation guide that Anthropic includes with the mcp-builder skill in its anthropics/skills repository.